Security Guidance, a plugin in the Claude marketplace, includes a security reminder hook. The hook intercepts three of Claude's operations: Write, Edit, and MultiEdit. For each one, it scans the code for dangerous patterns before the changes are applied, so that a potential security vulnerability is flagged while the file edit is still pending.